A QA engineer has to write test cases for the screen where administrators configure a project, and she needs to know which options must work and which can wait. For Canopy, the JIRA-like app specified in `prompts/canopy/BUILD_PLAN.md` in Anthropic's archived repository anthropics/riv2025-long-horizon-coding-agent-demo, the project settings page answers that.

It covers general settings, issue types, workflow settings, labels, components and custom fields. Workflow settings include board columns, status mapping and transitions, meaning which status can go to which. Two rules make clear test cases: the project key is not editable after creation, and deleting a label or a custom field shows an impact warning. Custom issue types and workflow auto-assign rules are marked as future features, so she can leave them out of the current tests.